Repeating a reminder after each tool call's result may look like a way to keep an agent on course, but on one model it can have the opposite effect: instructions that follow every tool result may be disregarded, even though the developer wrote them. The model is Claude Sonnet 5.5, and a harness built on it should drop the per-result reminder pattern.